**Q: If my `otelHeadersHelper` breaks, will Claude Code tell me? I'd hate to find out much later that nothing was being exported.**

It will as of Claude Code 2.1.275, which added a startup warning for this case. When an `otelHeadersHelper` is configured and it fails, the warning appears as the session starts.

The warning exists for the situation you describe: a session could silently export no telemetry, and the failure could go unnoticed. Since it is shown at startup, that is the moment to look for it. It applies to setups where the helper is configured.